**An agent that requires a tool call gets refused**

Picture an agent whose every request requires Claude to call a tool. One request is refused, and the agent retries with the token plus the partial assistant content. The API answers with `fallback_credit_token: the appended-assistant retry form is not available for requests with a forced tool_choice; resend the original request body (without the appended assistant message) to redeem this token.` Dropping the appended message resolves it. The trigger is a `tool_choice` of `any` or `tool`, a restriction of the fallback credit beta (`fallback-credit-2026-07-01`).